**Completion notifications from background subagents**

A completion notification is how a background subagent's results reach Claude in Claude Code. Because a background subagent runs concurrently with the main conversation, the notification arrives in a later turn. Claude waits for it before reporting the subagent's results. If you ask about progress before it has arrived, Claude reports that the subagent is still running.